Resuming a Compliance API listing of local sessions with a page token more than 24 hours old can miss sessions. The API accepts the token, yet applies the retention boundary as it stands at that moment. A blocked listing is better restarted later with no `page` value, or shrunk to a smaller `created_at` range that succeeds, leaving the omitted range for a separate export on another run. These two options are the fix for the list endpoint's 503 "The local-sessions index cannot currently evaluate retention overrides for this page. Try again later."